Letting a team lead edit only their own team's shared monthly budget isn't possible in the beta of pooled group budgets on Claude Enterprise plans. Editing rights cover every group, because the permission behind them is organization-wide. That permission is Billing: a custom role needs it set to "Can manage" to set pooled budgets. Primary Owners and Owners can also set them. The controls are in Organization settings > Usage.